**`rbac_groups.members.remove`**

`client.beta.organization.rbac_groups.members.remove(user_id, *, rbac_group_id)` is the beta method in the Anthropic Python SDK that takes a user out of an RBAC (role-based access control) group. It calls DELETE /v1/organizations/rbac_groups/{rbac_group_id}/members/{user_id} and returns a `BetaDeletedRBACGroupMember`. Its argument order differs from `members.list` and `members.add`, which take the group ID first: here `user_id` comes first and `rbac_group_id` must be passed by keyword.

```python
# client is an SDK client
result = client.beta.organization.rbac_groups.members.remove(
    user_id,
    rbac_group_id=rbac_group_id,
)
```